Resending messages after a sandbox fails to start is the wrong move in a Claude Managed Agents session on Amazon Bedrock that has an `s3_mount` or `s3_object` resource, because the session keeps the messages it accepted. In these S3-backed sessions, a successful response also does not confirm that a sandbox is running. The call that behaves this way, returning success without waiting for the sandbox, is Send Events (`POST /anthropic/v1/sessions/{session_id}/events`).